The content types that an Agent Skill bundles on Claude Platform each do one job best, a result of the Skill's filesystem model. Instructions, written as Markdown files, supply flexible guidance. Code supplies reliability, since the executable scripts that Claude runs through bash provide deterministic operations. Resources, such as database schemas or API documentation, serve factual lookup. An Agent Skill is a directory of materials that gives Claude domain-specific expertise, and a single Skill can include all three types at once.